Ahead of a weekly pipeline review, a regional sales director has a fixed set of accounts and limited hours for her team to spend on them. She wants the accounts put in order according to where partners are most active.

The `ecosystem-powered-pipeline-prioritization` skill, included in the Crossbeam Skills plugin in the Claude marketplace, works in two stages. First it scans a configured list of accounts for Crossbeam ecosystem intelligence and signals. The listing names three of these: partner deal activity, overlap populations and recent partner movements. It then ranks the accounts by signal strength. Because the scan runs over a configured list, the director's accounts need to be on that list for the skill to consider them. The ranking gives her an order for the review that rests on partner signals from Crossbeam.